**Q: Session delete on Google Cloud, Anthropic managed: do I put my Anthropic API key in the bearer header?**

Anthropic's example for that platform uses a Google access token instead. For the beta Delete Session endpoint, which permanently removes a Managed Agents session, the token comes from running `gcloud auth application-default print-access-token` inline. Two more headers go with it, `anthropic-version: 2026-10-21` and `anthropic-beta: managed-agents-2026-04-01`:

```bash
curl https://claude.googleapis.com/v1/projects/$ANTHROPIC_GOOGLE_CLOUD_PROJECT/locations/global/workspaces/$ANTHROPIC_GOOGLE_CLOUD_WORKSPACE_ID/invoke/v1/sessions/$SESSION_ID \
    -X DELETE \
    -H 'anthropic-version: 2026-10-21' \
    -H 'anthropic-beta: managed-agents-2026-04-01' \
    -H "Authorization: Bearer $(gcloud auth application-default print-access-token)"
```

The bearer value `$ANTHROPIC_API_KEY` belongs to the example that targets `api.anthropic.com` directly.